**Q: So if I follow this, an unmanaged class receives the Zoom SDK's callbacks first and then passes them to the managed wrapper?**

That's the callback bridging pattern in the Zoom plugin's SDK wrappers guide, part of Anthropic's knowledge-work-plugins repository. The unmanaged class is `NativeEventHandler`, a singleton obtained with the static `GetInst()`. Its methods, such as `onSessionJoin()`, forward to `ZoomSDKManager`, the managed C++/CLI wrapper, by calling `ZoomSDKManager::Instance->OnSessionStatusChanged(...)`, which raises the event that C# code receives.

```cpp
class NativeEventHandler {
public:
    static NativeEventHandler& GetInst() {
        static NativeEventHandler inst;
        return inst;
    }

    void onSessionJoin() {
        ZoomSDKManager::Instance->OnSessionStatusChanged("Joined", "Session joined successfully");
    }
};
```